Five department heads at a publishing house have asked Priya for access to Claude, and she has been handling requests in the order they arrive. When expanding Claude Enterprise across teams, Anthropic advises a different ordering: prioritize teams with strong use case fit and willing champions, the enthusiastic early adopters who help colleagues take up Claude.

For each new team, Priya follows the same steps. She conducts a brief needs assessment to identify high-value workflows. She provisions seats, including Claude Code for developer teams such as the group that maintains the company website. She delivers onboarding tailored to that team. Finally, she appoints a local champion to drive adoption and share early wins across the organization. A department with clear workflows and an eager volunteer therefore goes ahead of one that merely asked first.